**Why is there a `param.Null[string]()` in our Claude client?**

*Cleaning up inherited Go code. The opening request of each chat has this odd null inside `Diagnostics`, with an extra import just for it. Safe to simplify away?*

Leave it in. That line is how the Claude Go SDK sends cache diagnostics on the first turn of a conversation, when no earlier message exists:

```go
Diagnostics: anthropic.DiagnosticsParam{PreviousMessageID: param.Null[string]()},
```

The import is the SDK's `.../v2/packages/param` package. Shortening the value to a bare `anthropic.DiagnosticsParam{}` changes the behavior, because the empty struct sends nothing, which is the reason the null has to be explicit. `Diagnostics` belongs on every turn, and later turns swap the null for `anthropic.String(previous.ID)`, the previous response's ID.